**Where do the failure details arrive?**

Odile maintains a beekeeping logbook whose members link their own Claude organization for billing. She wants one function that reads every connection failure, and it keeps coming back empty for half of them.

Claude Platform OAuth (a Beta Service, so behavior can change) reports protocol errors in two places, and her app needs a reader for each. When the browser returns to her redirect URI, `auth.claude.com` puts the failure in four query parameters: `error`, `error_description`, `state`, and `iss`. When her back end calls the pushed authorization request (PAR), token, or revocation endpoint, the failure normally comes as a JSON body with `error` and `error_description`. The revocation endpoint uses HTTP 400 for most such refusals. Some responses from these endpoints use another format that might not be JSON, so the second reader needs a fallback based on the HTTP status.